Routing or rate-limiting by tenant can be done from headers that mirror values in the request body, but those values are unvalidated unless the protocol version in use requires headers and body to be checked against each other. For this reason, an intermediary enforcing such policy under Model Context Protocol (MCP) Streamable HTTP revision 2026-07-28 SHOULD confirm the version first. If a request indicates an older version or gives no version header, the intermediary SHOULD turn it away. The header to inspect is `MCP-Protocol-Version`.